**Consolidated tools in a Claude API request**

A consolidated tool groups related operations behind one definition and selects among them with an `action` parameter. `create_pr`, `review_pr` and `merge_pr` can become a single tool whose `input_schema` contains a property like this:

```json
"action": {
  "type": "string",
  "enum": ["create", "review", "merge"],
  "description": "The pull request operation to perform."
}
```

Having fewer, more capable tools cuts selection ambiguity and gives Claude a tool surface that is easier to navigate.